During review of a sailing route planner, a teammate spots a helper that trims the stored chat down to the newest summary marker without checking what the marker holds. If the marker were ever empty, a skipper's whole passage plan would be discarded.

That case exists. Threshold compaction, a Messages API beta (`compact-2026-01-12`) that summarizes older context at a token threshold, can return a `compaction` block with no summary. Its `content` is then `null`, or `None` in the Python SDK. The API ignores such a block and compacts nothing, so the original messages have to remain in the conversation. A Python guard for the helper:

```python
has_summary = any(
    block.type == "compaction" and block.content is not None
    for block in response.content
)
```

Trimming should happen only when `has_summary` is true. An app that uses async tools is always safe only when it keeps the originals, even after a real summary.